**Replacing the bundled Claude Code binary in the VS Code chat panel**

Suppose the Claude Code VS Code extension ships with a binary but you want the chat panel to use a `claude` binary of your own. That binary should come from Claude Code v2.1.339 or newer, and its path goes in `claudeCode.claudeProcessWrapper`. The swap changes more than the executable. Among other differences, you lose terminal and tab access, and a conversation may begin in a permission mode different from the one it would otherwise use.